**Since the vault hides the key from the model, does it matter how powerful the key is? I was going to reuse my broad GitHub token for a repo I'm mounting in Claude Managed Agents.**

It matters, because hiding the value doesn't limit its use. In Managed Agents (beta), the agent can do anything the key permits. At the service that issued the key, grant only the permissions the agent needs.

For a mounted GitHub repository, create a fine-grained token with the minimum permissions. Sandbox code can use that token to fetch from the mounted repository and push to it throughout the session. Include write access only if the agent has to push.